Long tool output that stops at 10,000 bytes in a cloud session transcript has hit the Compliance API's default cap, and the block says so with `"truncated": true`. Tool inputs have their own cap with the same default. Claude Enterprise reviewers can raise either one to the server maximum of roughly 1 MiB per string by passing `-1`. Passing `0` is an error that yields 400 Bad Request. On the remote session messages endpoint, the parameter for inputs is `tool_use_input_max_bytes` and the one for results is `tool_result_max_bytes`:

```bash
--data-urlencode "tool_result_max_bytes=-1"
```